**Two models touched one request: the first Claude model declined, the second answered. Whose prices apply?**

Each attempt is priced at the model that ran it. If the refusal is billed, it costs what any other request costs at the refusing model's prices. The retry is a separate charge at the fallback model's prices, added to any charge for the refusal. Refusals and fallback have no charge of their own on Claude Platform.

Say Claude Opus 5.5 declines and Claude Opus 4.8 answers. A billed refusal's input is priced at Claude Opus 5.5's $4 USD per million tokens, while the retry uses Claude Opus 4.8's $5 per million input tokens and $25 per million output tokens.